Even after every install of a Claude Enterprise MCP tunnel has printed its fingerprint, an older certificate authority (CA) can remain in use by a proxy without appearing in that output. The list that the Owner compares with **Certificates** could then lack an expected entry. The engineer fills that gap, with the Owner helping, in the tunnel check step named **Add any other CA that a proxy might still serve**.